**A plugin loads but one component path is dropped**

If Claude Code finds that a component path leads out of its plugin's directory, or can't verify that it stays inside, it discards only that path and keeps loading the plugin. To locate a path declared in `plugin.json` or the marketplace entry, look at the field name the message supplies, for example `hooks` or `commands`. In `claude plugin` command output the name comes last, as in `Path escapes plugin directory: ./../shared.md (commands)`. The other wording puts it first: `commands path escapes plugin directory: ./../shared.md`.